# Troubleshooting: MCP Inspector load runs that exit with a baseline or flag error

These entries cover load runs started with `mcp-inspector --cli <server> --method tools/call --load`. A baseline is a saved summary that `--load-baseline <file>` compares the current run against.

**Exit `1`, `load_baseline_invalid`.** The file is not a load summary, or it came from a run that stopped early. The Inspector reads the file before anything connects. JSON shape is flexible: both the CLI's `{ "result": … }` envelope and the bare summary printed by mcpdo or a piped run are accepted. Record a new baseline from a run that completes.

**Exit `1`, `load_baseline_mismatch`.** The two runs differ in shape, so their numbers would mean different things. The error lists every difference. Check the tool or scenario steps, concurrency, duration, request count, rate, open loop, connections, churn and stages. A stepped run is compared stage by stage.

**Exit `10`, `load_regression`.** A compared figure was worse than the baseline by more than the `--load-max-regression` budget. Absolute thresholds are evaluated before this check.

**The run got slower but did not fail.** Without `--load-max-regression`, the comparison only reports.

**No comparison lines appear.** They go to stderr after the summary, one line for each figure, and `--quiet` removes them.

**Exit `1`, `load_flag_conflict`, with `--load-connections` over stdio.** That flag opens `n` independent connections sharing the same transport, headers and OAuth, in place of the default single connection, to expose per-session state, setup cost, connection limits and contention across sessions. It works over HTTP and SSE only. Over stdio each connection would spawn a separate server process, testing `n` isolated servers rather than one server under `n` sessions, so more than one connection is refused.